Luca's client for fetching eligibility list files branches on the HTTP status alone. Every 404 lands in the same log line, so he cannot tell a retired file from an ID that matches nothing.

The Claude API's Download Eligibility List endpoint gives the specific reason in the response body, at `error.details.error_code`. Luca's code should read that field. The endpoint has three codes of its own:

- `eligibility_list_file_retired`, with HTTP status 404
- `eligibility_list_not_found`, with HTTP status 404
- `authorization_check_unavailable`, with HTTP status 503

His handler also needs a fallback branch, since this method, like any other, can return the API's general HTTP errors as well. The endpoint is `GET /v1/user_profiles/eligibility_lists/{eligibility_list_id}/content`. It is in beta, needs `platform-efs-attestation-2026-11-05` in the `anthropic-beta` header, and serves only platforms that Anthropic has approved for this.